The Owner role is required on the Google Cloud project that a platform uses for Enterprise Frontier Safeguards (EFS, beta) on Claude models on Google Cloud (Google managed). That project serves only end customers with EFS and has no production traffic, because its requests can be refused during setup. Speak with your Anthropic account team first in any of these cases: another of your Anthropic organizations uses the project, you use domain-restricted sharing, or you use VPC Service Controls.